# Handoff checklist: can a colleague audit the hill-climb without the chat?

Suppose the engineer who tuned a Claude-powered app with `/claude-api hillclimb` goes on leave, and a teammate must defend the chosen variant (one round's version of the app). All the teammate has is the flow directory, `.claude/hillclimb/<flow>/`. This checklist tests whether it is enough, and it should pass before any recommendation is made.

- [ ] **No number lives only in conversation.** Each figure supporting the pick can be confirmed from `report.html`, `narrative.md` and the per-round `vN/` files.
- [ ] **Deciding metrics appear in three places.** Anything that influenced the choice is on the result rows, in the status table and in the report.
- [ ] **Cross-case metrics have a table.** Some measures cannot sit on a single row, such as inter-rep consistency (how well repeated runs of a case agree) or anything else calculated over many cases. These go into `metrics.md` as a comparison table broken out by variant, which the full report viewer renders. A paragraph describing the comparison does not replace the table.
- [ ] **Doubts travel with the variant.** A round whose model-judged score rose implausibly far has a single-line `suspicious` string in its `summary.json`. The full viewer turns that string into a warning badge.
- [ ] **Mechanism activity is visible apart from the score.** A separate column counts how often the mechanism under test fired, for example memory writes, tool calls or artifacts produced. The wiring probe run before the loop showed only that the mechanism is able to work. The column shows whether it did so in each round.

With these in place, the teammate can see what each variant scored, whether its mechanism was active, and which results were questioned at the time.